The counters `cache_read_input_tokens` and `cache_creation_input_tokens` can each show 0 on a Claude Messages API request that sets `cache_control` correctly. That happens when the conversation falls below the minimum cacheable prompt length, the size a prompt must reach for prompt caching to apply. A demo with a one-line system prompt and three brief turns is too small. The two values hold at 0 until the conversation has grown enough to meet the minimum.